**Beginner question, sorry! I keep seeing "migration guides" in the Claude Platform docs. What's being migrated? I haven't built anything yet, so do I need them?**

The migration in question is a change of model: an application that runs on a previous Claude version switches to one of the latest Claude models. The guides are written for developers in that position. Someone whose invoice-parsing script calls an earlier Claude version and who wants it on Claude Haiku 5.5, for example, would open the Claude Haiku 5.5 migration guide. With nothing built yet, you have no earlier version to move from. The Models overview, which has performance comparisons, and the API overview, which has detailed specifications, fit your situation better.